The **Security posture** row on a custom role's **Admin permissions** tab in claude.ai can give that role access to the Security posture page, but organizations on a HIPAA-ready Enterprise plan do not have this row. Whenever custom roles lack the row, just three kinds of role open the page: **Owner**, **Primary owner**, and custom roles that have **Owner access**, which is a separate row on the same tab.